Latest or fixed is the choice that Python code makes about agent configuration each time it creates a Claude Managed Agents session. Handing over a bare ID string selects the agent's latest version. Holding the session to one specific version takes a dictionary with `"type": "agent"`, the `id` and an integer `version`. Either value goes in the `agent` argument of `client.beta.sessions.create()`.

```python
latest = client.beta.sessions.create(
    agent=agent.id,
    environment_id=environment_id,
)

pinned = client.beta.sessions.create(
    agent={"type": "agent", "id": agent.id, "version": agent.version},
    environment_id=environment_id,
)
```